`/commit` is one of the slash commands in the Commit Commands plugin from the Claude marketplace. When a user types it, the plugin stages the changes automatically and then creates a commit whose message is generated by AI:

```
/commit
```

Git has to be installed and configured for the command to be used.